**I'm building a self-service form for bringing teammates into Claude Enterprise. I planned a dropdown of roles that includes owner, plus a date picker for when the invitation lapses. Does the Admin API take both?**

Trim the dropdown and drop the date picker. The endpoint is `POST /v1/organizations/invites`, and for a Claude Enterprise organization its `role` has to be one of two values: `user` or `managed`. Owner is not an option on an invite. The expiry is assigned by the server and comes back as `expires_at` on the invite in the response, so your form can display that timestamp after submission. The call sends the invitation email itself, which means your form doesn't need a mailing step to deliver the invitation.